# Decision guide: leaving Claude Code 2.1.295 to work unattended

Claude Code 2.1.295 added or changed several controls that matter when nobody is watching a session. Each situation below points to one of them.

**If an action must not proceed when its hook breaks,** set `onFailure: "block"` on the hook. The option covers command hooks and HTTP hooks. With it, a hook that can't start, times out, or exits with an unexpected code blocks the action instead of letting it through.

**If you use unattended retry mode and want the waiting to end at some point,** set `CLAUDE_CODE_RETRY_WATCHDOG_MAX_WAIT_MS`. Unattended retry mode, `CLAUDE_CODE_RETRY_WATCHDOG`, waits out 429 and 529 errors, and the new variable limits how long it does so.

**If you are attached to a background session with a pending `/loop` wakeup,** pick the key that matches your intent at the idle prompt:
- To leave while the loop continues, press Ctrl+C twice. Ctrl+C there leaves the pending wakeup alone, so two presses detach you and the loop keeps running.
- To end the loop, press Esc.

**If you want to see the session's state in your terminal,** use a terminal that implements the Program Status Protocol (OSC 7501). Claude Code 2.1.295 added support for it, and such a terminal can show whether Claude Code is working, waiting on you, or done. The display depends on the terminal implementing the protocol.